**`--resume` and `--teleport` in the Claude Code CLI**

`--resume`, shortened to `-r`, reopens a specific Claude Code session. It accepts the session's ID or its name, and it can also show an interactive picker from which you choose a session. A third kind of value works in place of an ID: the absolute path to the session's `.jsonl` transcript file.

```bash
claude --resume auth-refactor
```

`--teleport` is a different flag for a different job. It takes a cloud session and resumes it in your local terminal.

```bash
claude --teleport
```